**Glossary: terms you meet when using Claude's text editor tool**

**Text editor tool.** This is an Anthropic-defined tool with which Claude views and modifies text files. Developers provide it in the `tools` list of a Messages API request.

**Command.** A command is one of the operations the tool exposes. At its debut on October 22, 2024, the tool covered viewing, creating and editing files with `view`, `create`, `str_replace`, `insert` and `undo_edit`.

**`text_editor_20241022`.** This string identifies that initial release, which accompanied Claude Sonnet 3.5. The model is now retired.

**`text_editor_20250429`.** This string identifies the version released for Claude 4 on April 29, 2025. Of the earlier capabilities, it removed only `undo_edit` and maintained the rest. The same release updated the name of the tool.

**`str_replace`.** This command swaps one piece of text for another and requires an exact match for the text being replaced. The renaming of April 29, 2025 was made to reflect the tool's `str_replace`-based architecture.

**`str_replace_based_edit_tool`.** This is the value of `name` in a tool definition whose `type` is `text_editor_20250728`:

```json
{
  "type": "text_editor_20250728",
  "name": "str_replace_based_edit_tool"
}
```

**Additional input tokens.** These are tokens that the tool needs beyond a request's base tokens. When the text editor tool is used alongside other Claude tools, account for the additional usage of every tool included, since the text editor's share is just one part of the sum.